**Odd result: my difficulty router costs more than sending everything to the large Claude model. I benchmarked it on our hard-cases set. Is routing a bad idea?**

The benchmark can't tell you, because a hard subset defeats a router by construction. A difficulty router predicts which requests need the big model. Give it only hard cases and everything goes to the big model, so you pay the routing overhead for nothing. Any savings exist only on the full traffic distribution, where easier requests can be routed elsewhere, so price the router on that full frame. One more caution applies even then: projected savings are paper-only until the predictor that makes the routing decision has been tested. Test it before counting the savings in a cost-reduction search.